**Q: Surely pointing a script tag straight at Zoom's own `source.zoom.us` host is the safest way to load the Video SDK?**

The `build-zoom-video-sdk-app` skill, in the Zoom plugin of Anthropic's knowledge-work-plugins repository, advises against it. It warns that ad blockers block `source.zoom.us` and recommends self-hosting the Zoom Video SDK to avoid issues. Its example downloads the file with curl:

```bash
curl "https://source.zoom.us/videosdk/zoom-video-1.12.0.min.js" -o js/zoom-video-sdk.min.js
```

The page then loads the local copy:

```html
<script src="js/zoom-video-sdk.min.js"></script>
```

With this setup the browser requests the SDK script from your own path, `js/zoom-video-sdk.min.js`.